A freelance illustrator uses Claude on the Pro plan and keeps typing one-off questions into a search engine about what happens to her chats, getting a scatter of forum posts in return. The place to start instead is the Anthropic Privacy Center at privacy.claude.com. It has a collection named Consumers, which holds 28 articles and is labeled for the Claude Free, Pro and Max plans.

Because Pro is one of those three plans, the Consumers collection applies to her account. She can open it at https://privacy.claude.com/en/collections/10663362-consumers and scan the article titles, which are often phrased as questions, such as "How long do you store my data?" and "Does Claude use my location?" Her brother, who uses the Free plan, and a colleague on Max would use the same collection.